A slowdown or throttling event on one route to Claude doesn't automatically reach Delight.ai's customers, because the company has provider-level redundancy, software engineer Clara Park said. Two paths also bring more regional and infrastructure flexibility than one would. The first path is the direct Anthropic API. The second, which Park valued for extra enterprise-ready infrastructure, regional flexibility, compliance alignment for some customers, and added capacity, is Amazon Bedrock.